**Error handling in the Zoom plugin's `createMeetingForUser`**

`createMeetingForUser`, the Zoom plugin's example for creating a meeting through `POST /users/{userId}/meetings`, gives two HTTP statuses their own error messages. A 404 is treated as the user being not found or not active. A 429 is treated as the rate limit being exceeded, with advice to try again later. Any other error is rethrown unchanged. The plugin is in Anthropic's knowledge-work-plugins repository, and its catch block reads:

```javascript
} catch (error) {
  if (error.response?.status === 404) {
    throw new Error(`User ${userId} not found or not active`);
  }
  if (error.response?.status === 429) {
    throw new Error('Rate limit exceeded. Try again later.');
  }
  throw error;
}
```